A hiking-itinerary app consults a stronger model only while choosing the route. For later small talk about gear, a cleanup commit removed both the consultation tool and the beta flag that came with it.

Only half of that cleanup is valid. Claude's advisor tool (beta) lets an executor model get guidance from an advisor model, and it leaves `advisor_tool_result` blocks in the history. The tool can leave `tools` when no advisor call is pending, but the Messages API still needs the `advisor-tool-2026-03-01` header to accept those blocks. In Python:

```python
response = client.beta.messages.create(
    model="claude-sonnet-5",
    max_tokens=16000,
    betas=["advisor-tool-2026-03-01"],
    messages=messages,  # history still holds advisor_tool_result blocks
)
```

The header covers advisor result blocks only, not thinking blocks. If the history has thinking blocks, removing the tool invalidates them and can bring a 400 error. That case needs `thinking.block_binding.prefix_mismatch_behavior` set to `"drop_block"` under the separate `thinking-binding-controls-2026-08-01` beta header.